Claude Code's `--model` flag and `ANTHROPIC_MODEL` environment variable apply only to the session you launch with them. That scope makes the flag the right tool for running different models in different terminals at the same time: launch each terminal with its own `--model` value rather than switching with `/model`.

```bash
claude --model opus
```

A second terminal can start the same way with another alias or model name.